A probe duration, a connection timeout and a domain are the three values that the Zoom plugin's example supplies when it starts a network diagnostic with the Zoom Probe SDK (`@zoom/probesdk`). The duration is written as `120 * 1000`, the timeout as `20 * 1000`, and the domain is the string `"zoom.us"`:

```javascript
const config = {
  probeDuration: 120 * 1000,
  connectTimeout: 20 * 1000,
  domain: "zoom.us",
};
```

Those settings make up the `config` object of the example named Comprehensive Network Diagnostic Pattern, which hands it to `prober.startToDiagnose`.